Is it worth writing a long guide for one particular search phrase? Jonas, an editor at a personal finance site, can't decide until he sees which pages already appear for that phrase and roughly how the clicks are divided among them. SERP analysis in the Ubersuggest plugin for Claude addresses this; SERP stands for search engine results page. According to the plugin's marketplace listing, the feature shows who ranks for a keyword, with page-level metrics and an estimated click distribution. The plugin's tool list includes `estimate_serp_clicks`. Jonas connects his Ubersuggest account and asks Claude in ordinary words who ranks for his phrase and how clicks are spread across the results. The listing describes the click distribution as estimated, and data access follows his Ubersuggest plan limits.